When end users have no way to send Claude open-ended prompts and get open-ended output, and your company keeps the key and safety data bucket, Claude Platform doesn't require checking customers for eligibility. That holds for Claude Platform itself. A deployment on Claude Platform on AWS, or on any other cloud platform, needs a conversation with the account team first. Under Enterprise Frontier Safeguards (EFS) for customer traffic (beta), this arrangement uses a single user profile, the API record that identifies requests, for the whole application.